**If a strict tool call gets cut off while streaming, will I always see an `error` event? That's the only thing I currently catch.**

No, an `error` event is one of three possible endings. When a streamed call to a strict tool (a Claude API tool defined with `strict: true`) ends unfinished, the stream finishes in one of these ways:

- with `stop_reason: "schema_enforcement_failed"`
- with an early stop such as `max_tokens`
- with an `error` event

Catching only the last one misses the other two, where the clue is the stop reason. In each case the unfinished `tool_use` block stays open with its input cut short. Check the stop reason as well, and run tool calls only when the stream ends with `message_stop` and the stop reason is `tool_use`.